Tomasz is a front-end engineer at a logistics company with a very large code repository. He wants new mockups grounded in the real product, so he adds the whole codebase as context for a design in his browser. The page begins to lag.

This matches a known limitation of Claude Design, the feature in which Claude creates designs and interactive prototypes on a canvas beside a conversation. A codebase is valid context for a design, but very large repositories can cause lag or browser issues. The suggested route is to link such repositories from Claude Code instead.

Claude Design also works inside Claude Code, on desktop or in the terminal, so Tomasz can ask Claude there to turn his idea into a design or use `/design`. He should expect complex projects with large codebases to consume more of his plan's shared usage limits.